What data structure should hold the schema? The question comes up at a wedding-catering platform, where four backend teams each need `claude-opus-5-6` to return menu requests in the same JSON shape, and the shape exists only as plain JSON.

Structured outputs on the Claude API accept such a raw JSON schema and make the response follow it. Each Claude SDK has its own container for the schema. TypeScript developers write an ordinary object literal. Go developers fill a `map[string]any`. In C#, the holder is a `Dictionary<string, JsonElement>`. Java builds a `JsonOutputFormat.Schema` through repeated `putAdditionalProperty()` calls.

For a flat object, all four teams put the same four keywords at the top level: `type`, `properties`, `required`, and `additionalProperties` with the value `false`. The Go version looks like this:

```go
Schema: map[string]any{
	"type": "object",
	"properties": map[string]any{
		"menu":       map[string]string{"type": "string"},
		"vegetarian": map[string]string{"type": "boolean"},
	},
	"required":             []string{"menu", "vegetarian"},
	"additionalProperties": false,
},
```